Each sprint, a design operations manager named Mei starts her QA pass the same way: she tracks down the tokens file and component inventory, gathers them again, and points Claude at them again. The screens change every two weeks, but the reference material she checks them against is needed every time.

When a team runs design QA regularly in Claude Cowork, the better setup is to create a project from the working folder. The working folder is the single folder on her machine that holds production screenshots, PR diffs, the tokens file and the component inventory, and Claude gets access to it in the Claude desktop app. Once Mei creates a project from that folder, her design system source stays attached, which suits recurring reviews that flag where shipped screens and pull requests have drifted from the system.